**Q: Does the Ordinal connector for Claude do anything with Slack? Can it tell me who engaged?**

Yes on both counts. Through the Ordinal connector, which lets Claude work inside a workspace on the Ordinal social media platform, Claude can boost posts to Slack. It can also track what Ordinal's listing in the Claude marketplace calls Amplify links, in order to see who engaged. Three tools in the connector's list have names matching these features: `ordinal_list_slack_boosts` for Slack boosts, `ordinal_list_amplify_links` for Amplify links and `ordinal_list_amplify_engagers` for Amplify engagers.